**Q: I want one particular version of a Code Artifact, not whatever it contains today. How do I download that with the Claude Compliance API, and will the response tell me its size up front?**

Call "Download Code Artifact Version Content", which takes both the Artifact's ID and the version's ID:

```http
GET /v1/compliance/apps/code/artifacts/{artifact_id}/versions/{version_id}
```

The content of that single version is streamed as the response body. It arrives in chunks, and there is no `Content-Length`, so your client cannot read the size from that header. Notice that this path ends at `{version_id}` and has no `/content` suffix. The path `GET /v1/compliance/apps/code/artifacts/{artifact_id}/content` is a separate endpoint for the Artifact's current content.